One sponsor is enough for a Member of the Model Context Protocol (MCP) project who wants to become the steward of a named area, as long as that sponsor is already a Maintainer or a Core Maintainer. Sponsorship does not complete the process, because the Core Maintainers must then approve the candidate. Both steps are needed to be made an MCP Maintainer.